The commit that a plugin marketplace most recently read from its repository can differ from the commit behind the plugin versions that members are served. An administrator of a Claude Enterprise organization therefore cannot assume that one identifies the other. The commit read by the last synchronization is reported by the Plugins API on the `plugin_marketplace` object, with `null` for marketplaces that are not synchronized, in the field `last_sync_read_sha`.